Dmitri's Rust backend powers a fiction-editing tool. When one Claude model declines a passage, his code catches that and resends the request to another model by hand, separately for streamed and unstreamed calls.

Version 0.4.0 of the Anthropic SDK for Rust, released on 2026-12-21, added a middleware for this job: `anthropic::beta::BetaRefusalFallbackMiddleware`. It handles `client.beta().messages()` calls, streamed or not. When a model refuses, the middleware sends the request to the next model in the list that Dmitri supplies. The resulting message gets a `fallback` block for each change of model, as with the API's own `fallbacks` param, so he can see where a switch happened.

His editors hold long conversations, and he wants later turns to stay with whichever model said yes. For that he passes a `BetaFallbackState` with `Call::extension`, which keeps a conversation on the model that accepted.